**The `code_execution` slug**

`code_execution` is a slug for `disabled_features`, the key that turns off features of the Claude for M365 add-ins. It removes server-side code execution, in which Claude runs Python in a sandbox outside the user's device. With the slug set, attached files stay in the add-in, which reads them there. Two things are unaffected: web search, and the code that Claude runs inside the add-in to read and edit the open document.